**Installing from an internal package mirror in Chat on 3P**

An organization that hosts its own package mirror needs two things before Claude can install from it in Chat's advanced file analysis sandbox in Claude Desktop on third-party (3P), version 2.42304.0 or later. First, the admin lists the mirror's host in `allowedEgressHosts`, which also lets sandbox commands, unprompted by default, upload to it and run its downloads. Second, the install command has to point at the mirror, since a package manager goes to its default index otherwise. With pip, that is done with `--index-url`.